**An hour ago I deleted an agent, and its weekly deployment hasn't been archived. Do I have an orphan that will throw errors every week?**

You don't. In Claude Managed Agents (beta), deleting the agent behind a scheduled deployment leaves the deployment in place for the moment. The next scheduled trigger detects that the agent is missing and archives the deployment at that point, so a weekly job may look unchanged for days.

That trigger writes no deployment run, the record normally kept for each attempt, and no further sessions are created. Archiving is terminal, so the deployment can't be modified afterward. The timing differs when an agent is archived instead of deleted: the deployment is then archived in the same operation.